**Q: If I install one of the partner-built plugins from the Claude for Legal marketplace and something breaks, I go to the vendor for help, right?**

Right. In Anthropic's Claude for Legal repository (anthropics/claude-for-legal), the plugins kept under the `external_plugins/` directory are built and maintained by their vendors. Installation is no different: they come from the Claude for Legal marketplace like any other plugin. Ownership is what differs, since the vendor owns the code, the connector and the support channel. One example is `cocounsel-legal`, built by Thomson Reuters, whose listed support address is cocounselsupport@tr.com.